Two settings switch a Docker Compose host over to private copies of the MCP tunnel stack images in Claude Enterprise. Picture an operator who has verified a release at its public addresses and copied it by digest into the company registry. What remains is telling the deployment to use those copies. On Docker Compose, the operator opens the `.env` file and sets both `TUNNEL_CLIENT_IMAGE` and `PROXY_IMAGE` so that they point at the copied images.